While designing how errors surface in an official Model Context Protocol (MCP) SDK, a maintainer finds that the pattern recommended across SDKs looks awkward in his language. He asks whether he is obliged to follow it.

He is not. The MCP SDK Working Group provides cross-SDK design guidance, recommending common patterns for API surface, versioning, deprecation, error handling, and extension packaging. The goal is SDKs that stay recognisably similar from one language to the next while remaining idiomatic. The group adopts this guidance by consensus, but it is advisory to per-SDK maintainers. The maintainer can use the recommended error-handling pattern as his starting point, and he and his fellow maintainers keep the final say, because an individual SDK's API design and versioning are theirs to decide autonomously.